**The lean system prompt in Claude Code 2.1.154**

The lean system prompt became the default in Claude Code 2.1.154 for all models apart from Haiku, Sonnet, and Opus 4.7 and earlier. The changelog for that version, which also introduced Opus 4.8, reported a second change, to the multiple-choice question prompt. It said Claude now reserved that prompt for decisions it genuinely cannot make itself, instead of asking when it already has enough context to proceed.